**An undo button that missed the version bump**

Priya builds a release-prep agent in TypeScript with the Claude Agent SDK and gave it an undo button. In one run, the agent rewrote `README.md` with the Edit tool and changed a version string in `package.json` by running `sed -i` in the shell. After undo, the README was back to normal, but `package.json` still had the new version.

Her button uses file checkpointing, which backs up files before the Write, Edit, or NotebookEdit tools modify them, so `rewindFiles()` can restore them. Changes made by a Bash command aren't undone by a rewind. The exception is a file that the main conversation had already edited with a tool such as Write or Edit. Only `sed -i` ever touched `package.json`, so the rewind left it alone. Had the agent made that change with the Edit tool, it would have been tracked.